**My takeaway from the toml migration dogfood in Anthropic's code-migration-kit is that the rulebook failed by leaving things out more than by getting them wrong. Is that fair?**

Yes, that was the conclusion of the run1-toml difference report in the code-migration-kit-with-claude-code repository. In its words, "The rulebook's weakness is not wrong rules — it is silence." A SILENCE was a question that the rulebook or inventory left unanswered, and the report counted 8 distinct ones. Two of them, float formatting and index semantics, let observable parity defects, meaning departures from the Python original's behavior, into Translation A, the rulebook-driven TypeScript port of toml 0.10.2's encoder. The report closed with a queue of 10 proposed amendments to the rulebook and the inventory.